If a `/code-review` run in Claude Code still follows a findings limit you typed in an earlier review, that is expected: the value given to `--max-findings`, whether a number or `all`, carries over to later reviews. Only non-interactive runs started with the `-p` flag leave nothing behind, because their value isn't remembered. To stop the carry-over, run the command once with `--max-findings default`. All of this applies to Claude Code v2.1.288 or later, the first version with the flag.